# Worked example: a marketplace that used to load in Claude Code

Priya added a plugin marketplace (a catalog Claude Code installs plugins from) called `claude-community` from a repository outside the `anthropics` GitHub organization. She did so on a Claude Code version earlier than v2.1.205, before the name was reserved. After she updates Claude Code, the plugins from that marketplace no longer load.

She tries a refresh in her shell:

```shell
claude plugin marketplace update claude-community
```

The output is:

```text
Marketplace "claude-community" is registered from an untrusted source: The name 'claude-community' is reserved for official Anthropic marketplaces. Only repositories from 'github.com/anthropics/' can use this name. To fix it, remove the marketplace and re-add it from the official source.
```

**Reading the message.** Two things are true together: the name is reserved for Anthropic's official marketplaces, and the registered source isn't an `anthropics` GitHub repository.

**Why it worked before.** Her old version checked the name only when a marketplace was added, so her entry kept loading after the name became reserved. From v2.1.205, the check repeats each time a marketplace loads or refreshes, and a failure stops the marketplace together with its installed plugins.

**Fixing it.** As a user, Priya removes the entry:

```shell
claude plugin marketplace remove claude-community
```

She then adds the marketplace again from the official `github.com/anthropics` repository.

The publisher of the third-party marketplace has a different job. Having used the name before it was reserved, the publisher must rename the marketplace and ask users to re-add it from the publisher's own source.